Rahul's manager asks how many tokens their reporting agent consumes per question. Rahul has been logging the numbers from the last Claude response only, although the agent makes several requests before it answers.

Each Claude API response carries its own `usage`, so the total for a multi-request loop is a running sum of input and output tokens. The Claude Cookbook's programmatic tool calling tutorial measures its traditional tool calling baseline this way, and also counts API calls and elapsed time. With the Anthropic Python SDK:

```python
total_tokens = 0
api_counter = 0
start_time = time.time()

# inside the loop, after each response
api_counter += 1
total_tokens += response.usage.input_tokens + response.usage.output_tokens

# when the loop ends
elapsed_time = time.time() - start_time
```

These three figures give Rahul a reference point for trying programmatic tool calling, in which Claude writes code that calls tools in the code execution environment to reduce latency and token consumption.